To reach the current model of a given Claude tier through the API, a developer needs its exact identifier for the `model` parameter. High-volume work uses `claude-haiku-4-5`, which is Claude Haiku 4.5. Daily production work uses `claude-sonnet-5`, which is Claude Sonnet 5. Hard problems go to `claude-opus-5`, the ID of Claude Opus 5. The highest available capability comes from `claude-fable-5-1`, which calls Claude Fable 5.1.